Nadia, a finance analyst, set two phone alarms to remind her to request her briefing and her end-of-day recap from Claude Cowork. She would prefer the briefing to be waiting when she sits down.

A scheduled task runs her customized skills on their own. She can open Scheduled in the sidebar or ask Claude directly:

```
Set up a scheduled task: run /start every weekday at 8:00am and /update every weekday at 6:00pm, both writing to Daily/<today>.md.
```

Here /start is the Productivity plugin's skill for the one-page morning briefing, and /update logs what landed and slipped and queues tomorrow's opener. In Claude Academy's "Daily bookends" example, the task runs against Calendar, Slack and Gmail and appends both outputs to that day's file in the Daily folder.